**How `/deadlines` connects to `/client-intake` and `/draft`**

The `/deadlines` skill in the legal-clinic plugin (anthropics/claude-for-legal) receives new deadlines from two other skills in that plugin. When `/client-intake` surfaces a timeline urgency, such as an eviction notice date, an asylum filing deadline or a hearing date, it offers to run the add mode with fields already filled in:

```
/deadlines --add
```

When a filing draft in `/draft` references a deadline, such as an answer due date or an objection window, that skill offers to add it too.